Must a client hold back its next message until the agent replies? In Claude Managed Agents it usually need not, since messages queue: events sent to a `running` or `idle` session are handled in the order sent. Check the session's stop reason first, though. With `requires_action` the session is waiting on the client, and with `budget_reached` it is paused at its budget. Both take settle events only. In the first case a `user.message` returns a 400 unless the session has async tools.